Gustavo manages build machines for a robotics team. His Claude Code shortcut is supposed to run a shell line and show the result, yet the line never runs.

The plugin-dev plugin's command-development skill (anthropics/claude-plugins-official) covers "Bash commands not executing" in its testing guide for Claude Code slash commands, with three checks:

```bash
# Check allowed-tools
grep "allowed-tools" .claude/commands/my-command.md

# Verify command syntax
grep '!\`' .claude/commands/my-command.md

# Test command manually
date
echo "test"
```

The first looks at `allowed-tools`, a field in the YAML frontmatter at the top of the command file. It matters because only allowed commands should run; an example value from the guide is `Bash(echo:*), Bash(date:*)`. The second finds the lines using the !` syntax, which is how a slash command executes bash. The third runs the underlying command by hand, and `date` and `echo "test"` are the guide's examples. Gustavo would run his own shell line instead.